**Q: How do I hand a git diff or an alert message to a Claude Code routine when I trigger it by API? Is there a size cap, and can I skip the body entirely?**

Use the `text` field. The experimental routine fire endpoint (`POST /v1/claude_code/routines/{routine_id}/fire`) accepts an optional string called `text` that supplies initial context for the run, such as an alert body, a failing log line or a git diff:

```json
{"text": "Sentry alert SEN-4521 fired in prod. Stack trace attached."}
```

The routine, a saved configuration in Claude Code on the web, receives this value alongside its saved prompt. The maximum is 65,536 characters; longer values return a 400 `invalid_request_error`. You can omit the body altogether, and any unknown fields you include in it are ignored.